A woman who runs a four-person landscaping company spends her evenings on invoices, unanswered inquiries and a month-end she keeps postponing. She wants help with the office side of the business without giving up control of it.

Claude for small business is Anthropic's offering for owners in her position. It helps them run and grow a business through ready-to-run workflows, which are prepared tasks that Claude carries out and the owner signs off on. On the running side, Claude closes the books, forecasts cash, prepares payroll and creates reports. On the growing side, it answers leads, drafts proposals, and plans, makes and measures marketing campaigns. The division of labor stays the same throughout: Claude drafts and prepares, while the owner makes the calls and signs off. She installs the Small Business plugin and picks which of these jobs Claude handles.